`organization_uuid` and `organization_id` share one scope on an Activity object, the record type returned by the Claude Compliance API Activity Feed. They differ in form, since `organization_uuid` expresses the organization as a UUID. Normally both identify the organization where the activity took place. Both are `null` when an event is tied to no organization, as with activities belonging to a member's account. On a copy of an activity, which the feed records for a linked organization, they identify the organization that received the copy.